Rate limits and quotas for Claude Models on Google Cloud (Google managed) are managed by Google Cloud, which operates the offering as part of its Agent Platform. A request for a larger quota therefore goes to Google Cloud. Its page titled "Quotas for Anthropic Claude models" gives the details, including the way to request a quota increase. Read about these limits before moving production traffic over from Claude Models on Google Cloud (Anthropic managed).